# Worked Example: A Static Bearer Credential in Terraform

The reference page for `anthropic_beta_vault_credential`, a resource of the Anthropic Terraform provider (`anthropics/anthropic`), illustrates the resource with this configuration. The token and the URL are placeholders.

```terraform
resource "anthropic_beta_vault_credential" "example_beta_vault_credential" {
  vault_id = anthropic_beta_vault.example_beta_vault.id
  auth = {
    static_bearer = {
      token_wo         = "bearer_exampletoken"
      token_wo_version = 1
      mcp_server_url   = "https://example-server.modelcontextprotocol.io/sse"
    }
  }
  display_name = "Example credential"
  metadata     = { environment = "production" }
}
```

**The vault.** `vault_id` takes the `id` of an `anthropic_beta_vault` resource, which names the vault that the credential is created in.

**The authentication block.** `auth` contains a `static_bearer` configuration with three entries: `token_wo`, `token_wo_version` and `mcp_server_url`. Write-only arguments on this resource are never stored in Terraform state and never shown in plan output, and setting one needs Terraform 1.11 or later. Terraform has no way to see that a write-only value has changed. Sending a new value therefore takes two edits: the value itself and its `_wo_version` companion. For `token_wo`, that companion is `token_wo_version`, set to `1` here.

**The labels.** Both remaining arguments are optional. `display_name` gives the credential a human-readable name and allows up to 255 characters. `metadata` is a map of strings for arbitrary key-value data. The example supplies a single pair, and the map accepts a maximum of 16, with keys of up to 64 characters and values of up to 512 characters.